**What do people actually build on top of Zoom Scribe? I'm hunting for ideas worth pitching.**

Zoom's blog posts `introducing-zoom-ai-services` and `voice-insights-modernize-customer-support-with-scribe` point to several. According to the Samples Validation reference in the Scribe skill of the Zoom plugin for Claude, those posts reinforce five of what it calls the highest-value downstream use cases:

- post-call summaries
- ticket enrichment
- compliance/audit logging
- searchable archives
- customer-support QA workflows

The reference considers the posts useful for this kind of scenario framing, which suits a pitch, though it does not accept them as authoritative documentation of the API surface.